**Q: Has an advisor ever cut the main Claude model's own spending by a real amount, or is the advice always pure extra cost?**

One measured pairing recovered about half. In August 2026, on Anthropic's internal 370-task agentic-coding benchmark, Claude Opus 5 acted as the executor (the model doing the task) and consulted a pre-release snapshot of Claude Fable 5.1 as its advisor. The executor spent $1.26 USD less per attempt than Claude Opus 5 alone at its default effort. The consultations cost $2.47 per attempt, so the saving paid for about half of the advice. At $6.21 per attempt, that pairing was the most accurate configuration measured at the time. The saving didn't carry over to a Claude Opus 5.5 executor in September 2026, which spent $1.36 with the advisor against $1.38 alone at `high`.